A regional radio network rents managed Kubernetes from a small local host, not from Google, Amazon, or Microsoft. Its developer wants playlist-scheduling agents there and has been trying to bend a GKE configuration into shape.

Self-hosted Claude Managed Agents has a setting for any cluster other than GKE, Amazon EKS, or AKS. In `cma-values.yaml`, set `platform` to `generic`. The cluster must offer a RuntimeClass for gVisor or another sandboxed runtime, and its name goes in `runtimeClass.name`:

```yaml
platform: generic
runtimeClass:
  name: <your-runtimeclass-name>
```

Two more requirements apply: the upstream Agent Sandbox controller with its extensions, and a network plugin that enforces NetworkPolicy.

Rewriting the GKE file by hand isn't necessary. The release archive's `kubernetes/chart/examples/` folder holds a complete values file for every kind of cluster.